Long changelog pages are eating the token budget of a release-digest bot for software teams. A large documentation page of 100 kB comes to about 25,000 tokens, and the bot needs only a few paragraphs. It runs on a Microsoft Foundry deployment hosted on Anthropic.

That hosting option supports the web fetch tool through the Messages API on all models and in all tool versions. The bot can use the latest, `web_fetch_20260318`, which supports dynamic filtering: Claude can write and run code that keeps only relevant content before it reaches the context window. Dynamic filtering is available with Claude 4.6 and later models and Claude Mythos Preview.

```json
{"type": "web_fetch_20260318", "name": "web_fetch"}
```

Foundry deployments hosted on Azure differ, since they are limited to `web_fetch_20250910`. Versions from `web_fetch_20260209` onward are not eligible for Legacy ZDR or EFS ZDR (zero data retention) by default, because they use dynamic filtering.